A bike-share operator's coding agent builds parsers for station logs. Transcripts are long because the agent guesses a format, writes code, discovers a mismatch and starts over. The developer worries that bringing in a smarter model would only raise the bill.

With the advisor tool, a Claude API beta (header `advisor-tool-2026-03-01`), an inexpensive executor model keeps doing the work while a stronger advisor model, for example `claude-opus-5-6`, supplies a plan. On coding and agent tasks this yields higher intelligence at similar cost under one condition: the advice must reduce total tool calls and conversation length.

The first timing behind that gain is an early initial call, placed after a few exploratory reads are in the transcript. Here the executor would open several sample logs, then call `advisor()` before writing the parser. The other timing, for difficult tasks, is a final call after file writes and test outputs.